An agent sorting a photo library on the Claude API receives a `create` command with the path `/memories/../config/settings.json`. The application should reject it, because the path contains `..`. A backslash calls for the same response, and so does a path that lacks the `/memories` prefix. Paths that look clean can still resolve elsewhere through a symbolic link, so anything whose true location falls outside the memory folder is refused too. Finally, deleting or renaming the memory folder itself would affect all notes and must be blocked. These are the refusal rules for memory tool commands.